**Q: Why do Claude TypeScript examples loop over the response and check `block.type`? Seems like ceremony just to print an answer.**

The check is what makes the code compile. In the Claude API TypeScript SDK, `response.content` from `client.messages.create` has the type `ContentBlock[]`. `ContentBlock` is a discriminated union: a set of block shapes told apart by their `type` field. Until you narrow a block by `.type`, TypeScript can't tell that it has a `.text` property, so the shortcut `content[0].text` produces a type error.

```typescript
for (const block of response.content) {
  if (block.type === "text") {
    console.log(block.text);
  }
}
```

Inside the `if`, the compiler treats `block` as a text block, and reading `block.text` is allowed.